Olu teaches languages online and has a small script that shows what his tutoring agent has written down about lesson plans. The paths and sizes look right, yet the text of every document comes back empty, and he suspects that nothing was saved.

The `null` values come from a default. On List Memories, the beta Claude API endpoint that lists the text documents (memories) in a memory store, the `view` query parameter decides whether each memory includes `content`. The default, `basic`, sets `content` to `null`. Olu asks for `full` to get the text:

```bash
curl "https://api.anthropic.com/v1/memory_stores/$MEMORY_STORE_ID/memories?view=full" \
    -H 'anthropic-version: 2026-10-21' \
    -H 'anthropic-beta: agent-memory-2026-07-22' \
    -H "Authorization: Bearer $ANTHROPIC_API_KEY"
```

The cost of `full` is page size: a page then holds at most 20 items, so reading a larger store takes additional page requests.